"Every preview I get says it could go either way," complains a portfolio manager who has ten minutes before the morning meeting. She wants a short note that commits to something.

The earnings-preview-single skill in the S&P Global plugin (GitHub repository anthropics/financial-services) addresses this with its executive thesis on page 1 of the report. It tells Claude to write at most 2-3 short paragraphs with bullet points. One or two sentences state what to expect from the print, meaning the upcoming earnings release. Then 4-6 bullets cover the report's own EPS (earnings per share) estimate versus consensus, guidance expectations, key metrics to watch, what would move the stock, and the key debates. On tone, the skill's instruction is: "Keep it direct and opinionated — take a view, don't hedge everything".